**I'm new to Claude Code and it says it can't connect because of some certificate thing. When I ran `/login` the wording was different. Are these two separate problems?**

They can be the same failure. An SSL certificate error means Claude Code received a TLS certificate that it couldn't verify. The usual message opens like one of these and goes on to say what to fix:

```text
Unable to connect to API: SSL certificate verification failed (UNABLE_TO_GET_ISSUER_CERT_LOCALLY). The certificate isn't trusted. ...
Unable to connect to API: SSL certificate verification failed (SELF_SIGNED_CERT_IN_CHAIN). The certificate isn't trusted. ...
```

During `/login`, and during the connectivity check at startup, that failure is worded differently:

```text
SSL certificate error (UNABLE_TO_GET_ISSUER_CERT_LOCALLY). The certificate isn't trusted. ...
```

Read the remainder of whichever message you get for the suggested fix.